# The Claude Code settings hierarchy

Claude Code assembles its configuration from five sources, ranked here from highest priority to lowest:

1. Managed settings, either server-managed or endpoint-managed, with enterprise-wide scope
2. Command-line arguments, for the session
3. `.claude/settings.local.json`, the developer's personal project settings
4. `.claude/settings.json`, project settings shared through Git
5. `~/.claude/settings.json`, the user's global settings

The top tier is what makes central policy enforceable, because neither user nor project settings can override it.

A Claude Enterprise organization can fill that tier without MDM by using server-managed settings. An Owner or Primary Owner defines them in the admin console at Organization settings > Claude Code > Managed settings. Signed-in clients download the configuration when they start and check for changes every hour, which suits companies with unmanaged devices or no device management infrastructure.

Permission rules are a core part of managed policy. Entries in `permissions.deny`, such as `Bash(curl:*)` or `Read(.env)`, block a tool or command for the whole organization. An entry in `permissions.allow`, such as `Bash(npm run test:*)`, marks a command as trusted. An entry in `permissions.ask`, such as `Bash(rm:*)`, requires the user's approval every time. Setting `permissions.disableBypassPermissionsMode` to `"disable"` stops developers from using `--dangerously-skip-permissions`.

Two further switches shut out contributions from lower tiers. With `allowManagedPermissionRulesOnly` set to `true`, only the permission rules in managed settings apply, and users and projects cannot add their own. With `allowManagedHooksOnly` set to `true`, only managed and admin-approved hooks run.